# Why Start in the Kitchen? The Strategy Behind Gambit Robotics

When Eliot Horowitz and Nicole Maffeo founded Gambit Robotics in January 2025, they chose the kitchen as the place to build. Horowitz, the CEO of Viam, is the founder and former CTO of MongoDB, while Maffeo brought experience in finance, computer vision and ML infrastructure at Google AI research. According to Anthropic's case study of the company, their reasoning was that the kitchen cuts across demographics, cultures and income levels. That breadth gave them two things at once: a good environment in which to train models, and a problem worth solving for nearly everyone.

The founders separate their long-term view from their near-term one. Over the long run, they believe the home will be served by specialized, distributed robotics, including robotic arms that can cook end to end. Nearer term, they see a massive opportunity in augmentation and assistance, in which the person still cooks and the machine helps. Maffeo put it this way: "People primarily want assistance to make cooking easier, quicker, and to get better results, not end-to-end automation."

A broader bet about the industry sits alongside this plan. Gambit regards hardware as the next big wave for AI, on the argument that the physical devices around models matter more as the models become cheaper and more capable. Maffeo tied that view to the company's use of Claude: "If you're building hardware that operates in the real world, you need a model that can reason under uncertainty, maintain long-running context, and communicate clearly with humans. That's where Claude stands out."